The `inferenceVertexOAuth*` keys configure Google OAuth for Vertex AI in Claude Desktop on 3P (third-party). `inferenceVertexOAuthClientId` is the "Google OAuth client ID", `inferenceVertexOAuthClientSecret` is the "Google OAuth client secret", `inferenceVertexOAuthScopes` is "Google OAuth scopes", and `inferenceVertexOAuthLoginHint` is the "Google OAuth login hint". All four are managed-configuration keys in the Connection category, and all four, including the client secret, also work with the Admin Console.